**Q: Queue drains fine. Target branch isn't advancing. Where do I look?**

Check whether the post-merge pipeline is failing. The correlation table in the fictional example merge-queue reference of Anthropic's On-Call Kit (anthropics/oncall-kit) covers this case: the queue drains, the target branch doesn't advance, and the failure is in the post-merge pipeline and not in the queue. The usual reading is that "the queue did its job; the stall is downstream." The reference then says to investigate the target branch's pipeline as its own incident. This row is recorded as seen once, in the fictional incident INC-130.